# How to record and carry out surface grants in Claude Enterprise

This procedure turns the surface-access decision into settings and handoffs. That decision covers which surfaces (Claude chat, Claude Cowork, Claude Code and any others in your contract) each group gets and when each is phased in. It depends on judgment rather than a mechanical rule, so the record includes your reasons.

1. **Write the plan group by group.** Mark the surfaces each group gets on day one, the ones you will phase in later, and why.
2. **Make a separate list of groups getting Claude Code.** Claude Code runs inside your engineering environment, so this grant travels with a boundary-configuration task for your platform lead.
3. **Brief the platform lead.** Hand over that list along with what each group's code touches. The boundaries live in Claude Code's managed settings, which the platform lead owns. They define which files, commands and network destinations Claude Code can reach for each group.
4. **Grant each surface through your organization's roles.** The surface must first be on organization-wide. Attach it to a group's role, and every Custom-role member of the group gets it. Members on built-in roles already have every surface that is on. For Claude Code, involve the platform lead at the same time, so the boundary configuration is ready when access is.
5. **Notify the budget owner if you set per-role default models.** A custom role can carry its own default model, which overrides the organization default for its members. Those defaults are where the spend settings begin, so the budget owner should get a heads-up.